**Q: Our coding eval runs unit tests, so anything that passes must be a working solution. We don't need to worry about the grader, do we?**

You do. The audit checklist in Anthropic's eval-audit-and-sweep skill warns that test-based and substring graders can be too lenient: a function that passes three weak unit tests may still be wrong on every edge case. It notes that when community efforts added more tests to popular code-generation benchmarks, several models' scores dropped by double digits, because subtly broken solutions had been slipping through. The suggested check is to write a deliberately wrong-but-plausible answer and confirm that the grader fails it.